**What are my options for making Sonnet, not Opus, the main model in Claude Code on Amazon Bedrock?**

There are two. The first is to set `ANTHROPIC_MODEL` to a full Sonnet model ID:

```bash
export ANTHROPIC_MODEL='us.anthropic.claude-sonnet-4-6'
```

The second is for the Bedrock Invoke API: set `ANTHROPIC_DEFAULT_SONNET_MODEL` and leave `ANTHROPIC_DEFAULT_OPUS_MODEL` unset.

```bash
export ANTHROPIC_DEFAULT_SONNET_MODEL='us.anthropic.claude-sonnet-4-6'
```

That second method works only while allowlist enforcement for the Default model is off, so check that before relying on it. The choice affects cost, because Opus models have a higher per-token price than Sonnet models and you're billed at the Opus rate if you don't pin a primary model.